**`claude_desktop_config.json` and a missing MCP server**

`claude_desktop_config.json` is the file where Claude for Desktop learns which Model Context Protocol (MCP) servers to launch, listed under the `mcpServers` key. When a server does not show up in the app, work through three checks:

1. Check the syntax of `claude_desktop_config.json`.
2. Make sure the path to your project is absolute, not relative.
3. Restart Claude for Desktop completely, which means fully quitting it, since closing the window is not enough.